**Q: I have a sinking feeling we blew past a cancellation deadline. What will renewal-tracker tell me?**

Run `/commercial-legal:renewal-tracker --missed`. That invokes Mode 4 of the renewal-tracker skill in Anthropic's claude-for-legal repository, which the skill calls "the bad news report". It lists agreements whose cancel-by deadlines have passed with no cancellation recorded, showing the counterparty, the date the cancel-by was, the renewal date and the status. It then lays out three options. You can negotiate a late cancellation, which the skill says rarely works but is worth asking for. You can accept the renewal and mark next year's cancel-by date now. Or you can check the agreement for other termination rights, such as termination for convenience or for cause.